# Planning memo: managing Claude Tag and workspaces from one Terraform repository

A platform team already uses the Anthropic Terraform provider for organization resources and now wants Claude Tag in Slack under Terraform too. This memo lists the constraints.

**What the repository covers today.** Organization resources call the Admin API. They manage workspaces and workspace members, service accounts, federation rules, encryption keys, and OpenTelemetry destinations. Developer API keys, invites, and usage reports fall in the rest of the Admin API, so the team calls the API directly for those.

**What Claude Tag adds.** The `anthropic_beta_claude_tag_*` resources, which call a beta API, manage Claude Tag in Slack for a Claude Enterprise organization. Their credential is an Enterprise Admin API key. They belong in a separate configuration or a dedicated provider block, pinned to the Claude Enterprise organization. That pin is `organization_id`, which no Claude API provider block may omit (cloud platforms use different arguments). The Claude Console's Organization settings page and `ant auth status` both show an organization's ID.

**The risk of sharing a configuration.** The provider takes the first credential available from this list:

1. `profile`, `api_key`, or `auth_token` in the block
2. `ANTHROPIC_API_KEY`
3. `ANTHROPIC_AUTH_TOKEN`
4. The profile named by `ANTHROPIC_PROFILE`
5. The federation environment variables
6. The active profile

If the Enterprise Admin API key sits in `ANTHROPIC_API_KEY`, a block that relies on entries 3 through 6 can pick that key up instead.

**Recommendation.** Use a separate configuration, or set `profile` in every other block so that entry 1 applies:

```hcl
provider "anthropic" {
  organization_id = "00000000-0000-0000-0000-000000000000"
  profile         = "platform-team"
}
```